Which reader suits a Claude API stream depends on what the Ruby program wants from it. A chat display that needs only words as they arrive uses `stream.text`. Code that inspects individual events, both raw ones and the helper events of the Anthropic Ruby SDK, loops with `stream.each`. When the goal is the finished message, including its usage and parsed tool input, `stream.accumulated_message` waits for the end and returns it. All three belong to the object from `client.messages.stream`. Text must be read while the stream is still unconsumed, as in this pairing:

```ruby
stream.text.each { |text| print(text) }
message = stream.accumulated_message
```